A game studio's tools developer wants a leaderboard of who studied Claude courses most this week. The prototype ranks people by how recently their record changed, and a colleague who worked through lessons all weekend sits at the bottom.

The prototype reads `updated_at` on Claude Academy enrollments from the Admin API, and that field isn't a measure of activity. It doesn't change as a member goes through lessons unless the status changes. Someone whose `status.type` is already `in_progress` can finish several lessons without moving it.

Enrollments also exclude scores, quiz attempts, time spent and progress through a course's lessons, so no other field fills the gap. A leaderboard can be built on what enrollments do hold, such as the number of courses with a `completed` status or the number with a value in `badge_issued_at`.